The `/build-zoom-bot` skill in the partner-built Zoom plugin for Claude keeps a list of three common mistakes in Zoom bot projects. First on that list is "Treating batch transcription and live media as the same workflow." The skill, which covers real-time media and transcript handling among its areas, regards batch transcription and live media processing as separate workflows.